**Q: New to Claude. How do I turn my messy planning notes into a doc my team can edit? Is there a special command?**

You just describe what you need in the chat, in ordinary language. For example: "Here are my notes for next week. Add them to a doc my team can edit. Include what's due, who owns what, and flag anything that carried over from last week."

Claude then creates the doc right next to your conversation. The doc is an artifact, Claude's term for things like documents, slide decks, and dashboards made from a chat. Once it looks ready, you can share it with teammates from your organization. What you can make and share depends on your Claude plan.